Confirming which request parts a new secret will be placed in takes no extra call in Claude Managed Agents (beta), because the create response returns both resolved booleans. The Python SDK example below registers a Notion key limited to `api.notion.com` and to headers, checks the credential type, then reads `.header` (True) and `.body` (False). The method doing the work is `client.beta.vaults.credentials.create`, given an existing `vault`.

```python
env_credential = client.beta.vaults.credentials.create(
    vault_id=vault.id,
    display_name="Alice's Notion key",
    auth={
        "type": "environment_variable",
        "secret_name": "NOTION_API_KEY",
        "secret_value": "ntn_your-secret-here",
        "networking": {"type": "limited", "allowed_hosts": ["api.notion.com"]},
        "injection_location": {"header": True},
    },
)
if env_credential.auth.type == "environment_variable":
    print(env_credential.auth.injection_location.header)
    print(env_credential.auth.injection_location.body)
```